**Q: We're building a SaaS product with about 300 customer companies, all uploading documents for Claude. How should we keep their files apart, and will we hit a cap?**

Create a separate workspace for each tenant. In the Claude Files API, the workspace is the isolation boundary for files: any API key with access to a workspace can access all files uploaded to it. One workspace per tenant gives each customer's data hard isolation from every other tenant's.

An organization can have up to 1,000 workspaces by default, so 300 tenants fit. If you need more, contact your account team.

On Claude Platform on AWS and Claude Models on Google Cloud (Anthropic managed), the cloud provider's IAM controls workspace access. Review how it applies before you rely on workspaces to separate tenants there.